**We listed one claude.ai connector by name in `deniedMcpServers`, but other connectors pointing at the same address still appear in Claude Code. Is that a bug?**

It is intended as of Claude Code 2.1.330. In that release, a name entry in `deniedMcpServers` was changed to hide only the claude.ai connector it names. Other connectors that share its URL are no longer hidden by that entry. To block every connector at that address, deny the exact URL instead. The two kinds of entry therefore serve different purposes: a name entry removes one specific connector, while denying the exact URL blocks all of the connectors at it.